On launch day, a small game studio's character-dialogue feature goes from a trickle of testers to a crowd of players within minutes. Some calls begin returning HTTP 429, and Yusuf, the backend developer, wonders whether the studio has overspent.

He checks `error.details.error_code` in the response from the Claude Messages API (`POST /v1/messages`) and finds `ramp_limit_exceeded`. A ramp limit caps how fast usage can grow, and this code means the request would exceed one. It differs from the spend-related 429 codes, `contract_spend_limit_reached` and `enforced_spend_limit_reached`.

The correct handling is to retry after the time given in the `retry-after` response header. Yusuf replaces his fixed one-second pause with logic that reads that header, waits for the stated time, and then sends the request again.